**Q: The description of `top_p` says 0.99 or more is fine, so why does Claude Opus 4.8 reject `top_p: 1`? I'm on API version `2023-06-01`.**

The model is stricter than the field's description. On Claude 4.7 and later models, which include Claude Opus 4.8, a `top_p` of 1 returns a 400 error even though the description allows 0.99 or more.

In Claude API version `2023-06-01`, Claude 4.7 and later models and Claude Mythos Preview accept these sampling values:

- `temperature`: only 1
- `top_p`: only 0.99
- `top_k`: not accepted

Any other value returns a 400 error. Sending `temperature` and `top_p` in the same request also fails, even with the accepted values. Change `top_p` to 0.99 or drop it from the request.